The `launch-review` skill belongs to the product-legal plugin in Anthropic's claude-for-legal GitHub repository, and it has Claude review a product launch category by category against a legal team's framework. One of its handoffs concerns marketing. When the launch has a substantial marketing component, the skill tells Claude to pass the claims section to another skill, `marketing-claims-review`. The condition is the word "substantial": the handoff applies to launches where marketing is a significant part of what is shipping.